**What's the dependable signal that a tool call needs me, once a Claude Managed Agents session has async tools? I can pick between webhooks, idle events and streaming.**

The call's own event, such as `agent.custom_tool_use`. With async tools in Claude Managed Agents (beta), the session stays `running` while other work continues, so a `session.status_idle` event or a webhook for a given call might never come.

You have two ways to see call events: keep an event stream open, or list events and include sessions that are `running` when you do. Idle events still appear, and several of them can list the same call, including one that you already started. Track the IDs of calls you've begun and run each call only once.